**I've cloned anthropics/healthcare and I'm reading through the Claude for Healthcare plugin. What's the difference between skills, agents and workflows in there?**

The plugin's README lays out three directories, each with its own role. `skills/` holds procedures Claude reads: steps, templates and domain reasoning, such as `skills/prior-auth` or `skills/contracts`. `agents/` holds specialists to which skills and workflows delegate narrow judgments. `workflows/` holds pipeline jobs that follow the pattern "fan out → verify → roll up", and you run them via `/workflows`. So skills describe how to do a task, workflows run as pipelines, and both can hand a narrow judgment to an agent.